**No sharing of operators between apps**

A team that runs both a production app and a separate test app for Linked billing (Claude Platform, beta) cannot have one service account operate both. Every OAuth app needs a dedicated account to do its billing, one that is not already operating a different app. After creating that account and its federation rule, open the app in the Claude Console, go to **Client authentication**, pick the account under **Operator service account**, and confirm with **Save**.